# Glossary: coordinate terms for the SDK computer toolset

The entries below describe the beta computer toolset (`BetaAbstractComputerToolset20260801`) in the Anthropic Python and TypeScript SDKs, used with a supported model such as `claude-opus-5-6`.

**Driver.** The developer's subclass, which operates the desktop. All coordinate scaling happens here, because the SDK hands points to the driver's methods exactly as Claude sent them.

**Screenshot pixels.** Positions in the full screenshots a driver returns. Each `coordinate`, each `start_coordinate`, and both corners of a `zoom` `region` are expressed in this unit.

**Display pixels.** Positions on the real desktop. If screenshots and display differ in size, incoming points are converted into this unit before the driver acts on them.

**Screenshot size.** A value that stays fixed for the session and shares the display's aspect ratio. With 1280x720 screenshots of a 2560x1440 display, `[640, 360]` corresponds to display pixel `(1280, 720)`.

**`region`.** The area a `zoom` call asks for. It is scaled by the same factor as any other point. A zoomed image does not become the new frame of reference: later points still refer to the full screenshot.

**At the cursor.** Where a click or scroll acts when it has no `coordinate`. Such a call has nothing to convert.

**Reverse conversion.** The step that turns the real cursor location into screenshot pixels before `cursor_position` reports it. In TypeScript:

```typescript
const SCREENSHOT_SIZE = { width: 1280, height: 720 };
const DISPLAY_SIZE = { width: 2560, height: 1440 };

function toScreenshot(x: number, y: number): [number, number] {
  return [
    Math.floor((x * SCREENSHOT_SIZE.width) / DISPLAY_SIZE.width),
    Math.floor((y * SCREENSHOT_SIZE.height) / DISPLAY_SIZE.height)
  ];
}
```

**`ToolError`.** The error a driver uses to refuse a call. A forward helper, `toDisplay()`, throws `new ToolError(...)` when a point falls outside the screenshot. TypeScript code imports it from `@anthropic-ai/sdk/helpers/beta/toolsets`.